**What does a buyer list cost OffDeal with its agent versus human analysts?**

Roughly $200 in compute, against upward of $12,000 the traditional way. According to Anthropic's case study of the investment bank OffDeal, the same list of potential acquirers would traditionally take a team of analysts more than a week to assemble. OffDeal's buyer sourcing agent, built on the Claude Agent SDK, produces it instead. CEO Ori Eldarov also claimed a difference in coverage: because the agent can programmatically sweep every permutation of sector, geography and acquisition history, "it surfaces buyers that a human team would be unlikely to find regardless of time or budget."